**Fading a backdrop light when the mouse stops**

A glow under the cursor can fade out by itself once the user stops moving, because the shader treats a mouse resting for half a second as lifted and keeps seeing lifted pointers for one more second. During that time the pointer's `gone` field climbs from 0 to 1. Fingers are tracked alongside the mouse, each with `at` for position plus `age` and `down`. A Claude Code mod's TypeScript shader reads all of this from `pointers`, for a `Shader` backdrop in the Desktop app's Code tab on v2.1.326 or later.

```typescript
for (const pointer of pointers) {
  light = max(light, 1 - pointer.gone)
}
```